**I just started managing our Gainsight community and I keep worrying that posts are going ignored. Could the Claude plugin help me spot those, or see which topics we haven't covered?**

According to its Claude marketplace listing, yes. The Gainsight Community MCP, listed as Gainsight (Customer Communities), connects your Customer Community to Claude, and the listing says it lets you "surface unanswered questions, identify content gaps, and pull engagement trends through natural language." The first of these addresses ignored posts and the second addresses uncovered topics. The third shows how participation is changing. In each case you describe what you want in ordinary words, such as asking Claude which questions in the community still have no answer.